Files in `/workspace` are deleted when sandboxes of self-hosted Claude Managed Agents on Kubernetes get replaced, and a network-mode switch can force that replacement. Moving into or out of `closed` or `gateway` leaves the current sandboxes nonfunctional; going from `publicInternet` to `closed` is one example. To avoid the loss, decide on sandbox network access ahead of real sessions and set it as `egress.mode` in the sandboxes chart's `cma-values.yaml`.